**Q: My skill has a `references/` folder, but I skipped the freshness fields. I assume users of legal-builder-hub will see some kind of warning?**

Yes, they will. The legal-builder-hub plugin in Anthropic's claude-for-legal repository reacts in two ways. Its skills-qa review rates a skill that has bundled `references/` but no `last_verified` date as "Some Concern". `last_verified` is the `SKILL.md` frontmatter field recording when the author last confirmed that the bundled references are current.

Separately, a skill without the freshness fields (`last_verified`, `freshness_window`, `freshness_category` and `verified_against`) is flagged "freshness unknown". The hub then warns the user at two points: when the skill is installed and when it is invoked.